Every request from a poetry magazine's submission-feedback tool comes back with an error, although nobody changed the code. The configuration names this model:

```
claude-3-opus-20240229
```

That ID is Claude Opus 3, which Anthropic retired on January 5, 2026. All requests to it return an error, so retrying will not help. The fix is to switch models. At retirement, Anthropic recommended upgrading to Claude Opus 4.5, which offered significantly improved intelligence at a third of the cost.

One exception applied to research. Researchers could request ongoing access to Claude Opus 3 on the API through the External Researcher Access Program. A researcher studying that specific model's output could apply there, while the magazine's production tool needs a different model in its configuration.